**Remove or relocate: handling sampling arguments in a 1.x upgrade**

Calls to the Claude API that tune sampling through keyword arguments need attention when a Python project adopts `anthropic` 1.x. Ask three questions of each call. Does it pin an older model? Does it visibly depend on the value? Will the code still send API version `2023-06-01` once upgraded? A single "no" means the argument is simply removed, and only three "yes" answers justify moving it into `extra_body`. The arguments concerned are `temperature`, `top_p` and `top_k`, none of which may stay as direct SDK arguments.